# Life Cycle of an Agent Managed with `anthropic_beta_agent`

The Anthropic Terraform provider's `anthropic_beta_agent` resource follows a Claude Managed Agents agent from creation to archiving. Its read-only attributes mark the stages.

**Stage 1: creation.** The new agent has an `id` and a `created_at` timestamp in RFC 3339 format. Its `version` is 1, and `archived_at` is null because the agent is not archived. Unless the configuration says otherwise, `deletion_protection` is `true`.

**Stage 2: modification.** `version` increments when the agent is modified. The resource also exposes `updated_at`, another RFC 3339 timestamp.

**Stage 3: a change of beta headers.** The `anthropic-beta` header always carries `managed-agents-2026-04-01`. The provider's `betas` add to it, and so does the resource's own `betas` argument, a list of strings. If that list is the only thing edited, Terraform updates the resource in place.

**Stage 4: a beta value stops working.** Should the API cease to accept an entry in the resource's `betas`, the list is corrected first, and the correction is applied with `terraform apply -refresh=false`.

**Stage 5: retirement.** Destroying or replacing the resource archives the agent. While `deletion_protection` is `true`, Terraform refuses both operations. The argument has to be set to `false`, and that change applied, before the destroy or replacement is run. For an archived agent, `archived_at` holds the time of archiving.